# Design note: a scheduled check of project tag keys

**Goal.** A scheduled job confirms that the organization can still read its project tag keys, the names that appear in projects' `tags`, through the Claude Admin API. The Admin API for project tags is in beta for eligible Claude Enterprise organizations.

**Request.** The job calls List Project Tag Keys over raw HTTP:

```bash
curl https://api.anthropic.com/v1/organizations/apps/project_tag_keys \
    -H 'anthropic-version: 2026-10-21' \
    -H 'anthropic-beta: ce-project-tags-2026-10-09' \
    -H "Authorization: Bearer $ANTHROPIC_API_KEY"
```

**Credential.** `ANTHROPIC_API_KEY` holds an Admin API key at the organization level with the `read:project_tags` scope, which is the credential this endpoint accepts. It is sent as a bearer token in the `Authorization` header.

**What gets logged on success.** The endpoint lists keys from newest to oldest, so the first entry of the `data` array is the most recently created one among those returned. The job records that entry's name and does not need later pages.

**What gets logged on failure.** The job records the HTTP status together with `error.details.error_code` from the response body, where the endpoint's specific codes are reported. It recognizes two of them: `cmek_key_disabled`, which comes with status 400, and `sandbox_egress_restricted`, which comes with status 403. The general HTTP errors can also occur, so the handler has a fallback branch that logs the status and body when neither code matches.

**The `404` case.** This status results either from a missing `anthropic-beta: ce-project-tags-2026-10-09` header or from an organization without access to project tags. The job's alert names both possibilities so that the person on call checks the header and the organization's access.